**Ten minutes after uploading our answer to a Safety Case, I spotted a mistake in it. Overwrite it, or is it too late?**

That depends on whether Anthropic has already read a valid version. With Enterprise Frontier Safeguards (beta), the first valid response file that Anthropic reads is the one that counts, and it can't be changed afterward. Up to that moment you can replace the file in `review-responses/`, so fix it now.

If the mistake made the file invalid, such as a `case_id` that differs from the file name, it didn't count as a response. Anthropic sends no message about invalid files, which leaves your team to check each one against the validity rules. Anthropic reads the prefix on a schedule, so allow a day; if the case's `status.type` is still `open` after that, recheck the file and replace it.